**Q: What URL and auth do I use to update a Claude memory store on Google Cloud with the Anthropic managed setup?**

On Google Cloud (Anthropic managed), the beta Update a Memory Store request is a POST to `claude.googleapis.com`, with your project and workspace ID in the path and the location set to `global`. The bearer token is an access token printed by `gcloud` from your application-default credentials:

```bash
curl https://claude.googleapis.com/v1/projects/$ANTHROPIC_GOOGLE_CLOUD_PROJECT/locations/global/workspaces/$ANTHROPIC_GOOGLE_CLOUD_WORKSPACE_ID/invoke/v1/memory_stores/$MEMORY_STORE_ID \
    -H 'Content-Type: application/json' \
    -H 'anthropic-version: 2026-10-21' \
    -H 'anthropic-beta: agent-memory-2026-07-22' \
    -H "Authorization: Bearer $(gcloud auth application-default print-access-token)" \
    -d '{}'
```

Note the `/invoke/` segment before `v1/memory_stores`. Swap the empty `{}` for any of the optional `name`, `description` and `metadata` fields you want to change.